# Choosing a quick way to reach Claude on iOS

Claude for iOS offers four system-level integrations: the "Ask Claude" App Intent, the use of that intent inside iOS Shortcuts, the Claude widget, and the "Analyze Photo with Claude" control. All four are available on iOS 18 and above. The right one depends on what you want to send and where you are when you send it.

| Your need | Use | Where it lives |
|---|---|---|
| Ask one question or hand off one task without opening the Claude app | "Ask Claude" intent | Spotlight search, Siri, the Share menu, any app that supports iOS intents |
| Run several steps or involve other apps | "Ask Claude" action in a shortcut | The Shortcuts app |
| Start a chat, dictate, or take a photo with a tap | Claude widget | Home Screen or Today View |
| Send an image for analysis quickly | "Analyze Photo with Claude" control | Control Center or Lock Screen |

For a single request, the intent is enough, because it works as a standalone feature. Move to Shortcuts when the job is a workflow: a shortcut can chain multiple "Ask Claude" actions, combine Claude with other apps and actions, automate a workflow, and process Claude's responses in various ways.

Photos have two routes. The widget's camera button takes a picture to share with Claude for analysis, and it sits next to a chat button that begins a new conversation and a microphone button that opens the app in dictation mode. The "Analyze Photo with Claude" control suits moments when the phone is locked. After you place it on the Lock Screen, you can reach it without unlocking the device or opening the Claude app first.